Sofia is indexing a long market study that won't fit in one prompt. She wants Claude to write a note placing each passage in the study, and she has been attaching randomly chosen excerpts as background. She suspects there is a better way to choose them.

Contextual retrieval, taught in Claude Academy's "Claude with Amazon Bedrock" course, specifies what to include when a large document has been split into chunks. For each target chunk, the reduced context has two parts:

- A few chunks from the start of the document, which often contain summaries or abstracts.
- The chunks immediately preceding the target, which provide local context.

In a nine-chunk document, for example, chunk 9 can be contextualized using only chunks 1 to 3 and chunks 7 and 8. Chunks 4 to 6 are left out of that request. Sofia replaces her random picks with this selection.